To confirm that Claude Code refreshed a plugin marketplace (a catalog of installable plugins), look for the success line, which depends on where you ran the refresh. Seeing `✔ Updated 1 marketplace` means the slash command `/plugin marketplace update` succeeded inside a session. Seeing `Updated marketplace: <name>` means the shell command `claude plugin marketplace update` succeeded in your terminal.